**We've never turned on prompt caching. Would moving late instructions into `role: "system"` messages inside `messages` give us cache savings for free?**

Not by itself. A mid-conversation system message in the Claude Messages API leaves an already cached prefix intact, but appending one creates no cache entry. Caching occurs only when the request includes `cache_control`, through either the top-level automatic caching field or an explicit breakpoint on a content block. Without one of those, there are no savings to preserve.

An explicit breakpoint ahead of the new instruction looks like this:

```json
[
  {
    "role": "user",
    "content": [
      {
        "type": "text",
        "text": "Review this contract draft: ...",
        "cache_control": { "type": "ephemeral" }
      }
    ]
  },
  { "role": "system", "content": "Cite clause numbers in every comment." }
]
```